"What actually stops a stranger from calling our inventory tools?" asks the lead of a furniture retailer's warehouse app, after the team connects an internal MCP server to Claude. The developer needs an answer for each kind of attacker.

With an MCP tunnel in Claude Enterprise, three layers protect a request, and each has its own job:

- **Outbound connection:** The tunnel client opens a TLS connection authenticated with a connect token, so clients lacking a valid token don't receive the tunnel's requests.
- **TLS session:** Encryption runs from Anthropic through the tunnel to the retailer's proxy, so networks and systems in between can't read or change MCP payloads.
- **OAuth:** Sign-in on each MCP server blocks unauthorized use of tools by traffic that has already reached that server.

Separately, Anthropic restricts tunnel access, which stops callers on the internet. Other threats, including impersonation of the proxy, remain despite these layers.